# One set of tools, three kinds of search: the modes of `/brief` compared

The `/brief` skill in the legal plugin of Anthropic's anthropics/knowledge-work-plugins repository has daily, topic and incident modes. They draw on overlapping tools, but the skill tells Claude to look for different things in each, and only in tools that are connected.

**Chat.** A daily brief covers overnight messages in legal team channels, direct messages requesting legal input, escalations or urgent requests, and mentions of legal-relevant topics (contract, compliance, privacy, NDA, terms). A topic brief searches chat for team discussions of the queried subject. An incident brief scans for real-time discussions and escalations.

**CLM (contract lifecycle management).** In daily mode, Claude checks for contracts awaiting review or signature, expiration dates approaching in the next 30 days, and newly executed agreements. Topic mode looks for related contracts or clauses. Incident mode looks for affected contracts, indemnification provisions and insurance requirements.

**CRM (customer relationship management).** Only the daily mode lists it, for deals moving to stages that require legal involvement and new opportunities flagged for legal review.

**Documents.** A topic brief searches internal memos, prior analyses, playbooks and precedent. An incident brief scans relevant policies, response plans and insurance coverage.

**Email and calendar.** Topic mode searches email for prior communications on the subject. Incident mode scans email for communications about the incident and the calendar for scheduled response meetings.

The two query-driven modes also differ in workflow. `/brief topic [query]` accepts the user's query, searches, and synthesizes the findings into a structured brief. `/brief incident [topic]` accepts an incident topic or description, rapidly scans all connected sources, and compiles an actionable brief.